**Three kinds of input, three upload code paths?**

*Our importer receives files from disk, from URLs and as byte arrays. I was about to write a separate uploader for each with the Anthropic Java SDK. Can they share code?*

They can. All three become an `InputStream` that you pass to `value(...)` on the builder of `MultipartField`, the SDK's class for file arguments. The stream is created differently in each case:

```java
// Local path
InputStream fromDisk = Files.newInputStream(Paths.get("/path/to/file.pdf"));
// URL
InputStream fromUrl = URI.create("https://example.com/path/to/file").toURL().openStream();
// Bytes in memory
InputStream fromBytes = new ByteArrayInputStream("content".getBytes());
```

One helper can then take the stream, a filename and a content type, build the field with `MultipartField.<InputStream>builder()`, place it in `FileUploadParams.builder().file(...)` and call `client.files().upload(params)`.